**Q: I'm new to the Go SDK. Can I list only the workspaces for certain user profiles instead of fetching them all?**

A: Yes. Version 2.19.0 of the Anthropic Go SDK (anthropic-sdk-go), released on 2026-12-07, added a `user_profile_ids` filter to list workspaces. Don't confuse it with the `ids` filter on the same operation, which came earlier, in version 2.6.0 (2026-11-04). Version 2.19.0 also added a `storage_capacity_reached` error code on workspaces. Two more additions shipped alongside those: `plugin_id` in organization skills analytics, and typed errors for the eligibility list methods of the beta user profiles resource.